Some teams want Claude to look things up online or run code in a sandbox while leaving the execution to someone else. The Claude API supports this for web search, web fetch and code execution: Anthropic performs the operations, and the application consumes the output, with `server_tool_use` blocks showing what ran. A paused loop or a simultaneous client tool call are the main cases that need further action from the application. This approach is known as server-executed tools.